The container behind the Claude API's code execution tool has Python libraries for file processing and general utilities pre-installed. For file processing, the list is openpyxl, xlsxwriter, pillow, pypdf, pdfplumber, python-docx and python-pptx. The utilities are tqdm, python-dateutil, pytz and sqlite3. Claude can use any of them in the code it runs inside the sandbox.